The plugin "OG for Google Ads: Manage, Audit & Report" handles a range of Google Ads tasks, according to its Claude marketplace listing. It can audit the account and show which search terms waste budget. It can also add negative keywords, create campaigns and ads, and change budgets and bids. Keyword research and checking conversion tracking complete the set of tasks that the listing names.